**Can Claude reason and call tools in the same workflow?**

Yes. Consider a Claude API application on `claude-sonnet-5-5`, a model that supports thinking, in which Claude reasons about a question and calls a tool along the way. The exchange spans several requests, which together form a tool loop. As the application makes those requests, it returns the reasoning blocks from Claude's responses to the API. Reasoning tokens are billed as output when Claude generates them, and blocks from earlier turns that stay in the context are billed as input. The blocks being returned are thinking blocks, and the combination is known as thinking with tool use.